`REVIEW-CYCLE-INCOMPLETE` is the failure marker in the Claude Cookbook's scheduled repository reviewer (Claude Agent SDK, Python), and it can print even when no `ResultError` was raised. After a run returns, the recipe checks three conditions: `subtype` is not `"success"`, `session_id` is `None`, or the structured payload is empty. Any one makes the run incomplete. For the first run, the code prints the marker and raises `RuntimeError`, because there is no session to resume.

```python
if first.subtype != "success" or first.session_id is None or not first.payload:
    print(f"REVIEW-CYCLE-INCOMPLETE stage=run-1 subtype={first.subtype}")
    raise RuntimeError("run 1 did not complete; there is no session to resume")
```